**Q: Which files should I have ready before running the privacy-legal cold-start interview?**

Have three ready for Part 4, "Seed documents", which is budgeted at 3-4 minutes. The cold-start-interview skill in Anthropic's privacy-legal plugin (claude-for-legal repository) asks for them because they show how your team actually works:

1. Your current privacy policy, the public one.
2. Your standard DPA (data processing agreement) template, the one you push on customers or vendors.
3. One privacy impact assessment (PIA) that you're happy with.

The skill directs Claude to read all three. The policy shows what you have committed to, the DPA template is your stated playbook to compare with your interview answers, and the PIA supplies your structure. The privacy policy can be given as a URL or a file.